**Timing question: does each of these run before or after Claude answers? Inference hooks, Compliance API.**

Inference hooks run before, and the Compliance API works after. In a Claude Enterprise organization, Inference hooks sit inline: when a user submits a governed prompt, Anthropic sends the conversation transcript to your AI security server (the HTTPS service that your organization or its security vendor operates) and waits for an allow or deny verdict ahead of inference. The wait lasts up to the verdict timeout that your organization configures, 5 seconds by default. A denied request never reaches the model.

The Compliance API has no place in that path. It acts after the fact, retrieving records of what already occurred.